**Three systems, three jobs: Git, the Skills API and the registry**

Teams that manage Agent Skills across a company work with three systems, and most day-to-day questions belong to exactly one of them.

**Git holds the files.** Each Skill is a directory with `SKILL.md` and whatever files are bundled with it, which fits a Git-tracked folder naturally. Go to Git to see how a Skill changed over time, to review an edit in a pull request, or to roll files back.

**The Skills API distributes them.** Its endpoints upload, version and manage Skills. Distribution is scoped to the workspace, so once a Skill is uploaded, all members of that workspace can use it. Claude Models on Google Cloud (Anthropic managed) is an exception, where sharing works differently.

**The internal registry describes them.** The organization maintains this catalog itself, with five fields for every Skill: Purpose, Owner, Version, Dependencies and Evaluation status. Entries use names that follow one convention throughout the organization.

Some examples of routing a question:

- "Who do I ask to fix `formatting-sales-reports`?" Check Owner in the registry, which names the team or individual responsible for maintenance.
- "What is this Skill for?" Check Purpose, which states the workflow that it supports.
- "Which version is live?" Check Version, which records the one currently deployed.
- "What changed in `SKILL.md` last month?" Read the Git history.
- "How do colleagues in my workspace get the Skill?" Upload it through the Skills API.